**What else should I hand Claude alongside shell access if the job is debugging code?**

Add the text editor tool, which pairs well with the bash tool on the Claude API. The text editor tool views and modifies text files in order to debug, fix and improve code. The bash tool lets Claude request a shell command, which your application runs in its own session before returning the output. With both present, Claude edits a file using one tool and requests the command that runs it using the other. For a failing test, that could mean changing the source file with the text editor tool and then requesting `pytest && coverage report` through bash. Interactive editors such as `vim` can't run in the bash session.